**A 200 that hides missing Claude Opus 5.5 reasoning**

Sending a Claude Opus 5.5 conversation to Claude Sonnet 5.5 or back to Claude Opus 5 returns 200, yet the new model never sees the earlier reasoning. Neither is among the models able to read Claude Opus 5.5's `thinking` blocks. Apart from Claude Opus 5.5, that set is Claude Sonnet 5.6, Claude Opus 5.6, Claude Mythos 5.2, Claude Fable 5.2, Claude Mythos 5.1 and Claude Fable 5.1; moving to one of those yields an empty `input_transformations` list on the Claude API. Outside the set, the drop reason is `model_binding_mismatch`.